If one administrator asks for more capacity on Claude Models on Google Cloud (Anthropic managed) through the Claude Console in the morning, a colleague can't file a second request that afternoon, because the organization gets one request every 24 hours. The review is done by Anthropic Support, which replies to the single **Contact email** given. Provided the organization has no HIPAA readiness, ZDR (zero data retention), or CMEK (customer-managed encryption keys), the path is the **Rate limits** page: click **Request higher limits** at the top right, complete all fields, then click **Send request**.